**How long a finished agent stays ready**

Up to 4 hours is how long a finished agent usually stays ready in Claude Code, compared with one hour before December 9, 2026. The increase came in version 2.1.341 and has a condition attached: it holds while the agents view is open.